`items.schedule.cron` is the cron variant of a deployment's recurring schedule in the `anthropic_beta_deployments` data source of the Anthropic Terraform provider. It has four read-only attributes:

```
expression
timezone
last_run_at
upcoming_runs_at
```

`timezone` is a string containing an IANA timezone identifier, for example "America/Los_Angeles" or "UTC". The other three give the cron expression, the start time of the most recent scheduled run, and upcoming occurrences.